**Trusted Devices and biometric data**

Trusted Devices, the setting that verifies devices for Claude Code Remote Control, runs its biometric checks on the device itself, through the operating system or browser. The mechanism is the same one passkey sign-in uses. Anthropic never receives or stores fingerprints, face data, or any other biometric information. What is stored is limited to the device's public key and basic metadata such as display name, platform, and enrollment time.